The same branch of a hotel check-in kiosk app got two reviews. The automatic one appeared on the GitHub pull request without trouble. The one a developer started in his terminal was stopped with a blocked-by-policy message, and he wonders why the company filter treated them differently.

The filter is an AI security server connected through Inference hooks, which let a Claude Enterprise organization allow or deny governed requests before the model runs. Code Review (research preview) runs reviews on GitHub pull requests using model calls that Anthropic makes for the organization. Those calls aren't governed and aren't sent to the server.

A review that a user runs locally in Claude Code with `/code-review` is governed. The server saw that request and denied it. To continue locally, he removes the denied content, using `/rewind` or `/clear`.